**Q: We run our expenses through Expensify. Am I right that the tax-prep skill in Anthropic's small-business plugin only reads from it and won't change anything there?**

Yes. When Expensify is connected, the tax-prep skill treats it as read-only. The skill uses it for one thing, which is finding the expenses that have no receipt attached. Claude is told to surface the total and the count of those expenses alongside the tax estimate. The skill's reasoning is that an unsubstantiated deduction is the item the accountant will ask about first, and that "it is cheaper to find now than in April."